A direct message (DM) with Claude is the easiest place in Claude Tag to learn what Claude knows and what it can do for your work. The method is to ask it directly. Two good opening questions are "What do you know about me, and what sorts of things can you do for my work?" and "What can you access from here?"